**My manager wants a ticket list for moving our service from Claude Fable 5.1 to Claude Fable 5.2. What goes on it?**

Ticket one is changing the model ID from `claude-fable-5-1` to `claude-fable-5-2`. Five review tickets follow it:

1. **History edits:** if your code builds the `messages` array, test whether it alters earlier turns, because Claude Fable 5.2 answers a failed prefix check with a 400 error.
2. **Model switches:** most models can't read Claude Fable 5.2's thinking blocks, so audit any router or fallback.
3. **Computer use:** outside Amazon Bedrock, declare `computer_toolset_20260801` in place of `computer_20251124`.
4. **Advisor tool:** a Claude Fable 5.2 executor needs its advisor's `model` set to `claude-fable-5-2` or `claude-mythos-5-2`.
5. **Evals:** rerun them, including an effort sweep that begins at the default, `high`.